A Go file that prints Anthropic Go SDK spans to the console refers to four OpenTelemetry package names, and each needs an import path. Calls to `otel.SetTracerProvider` and `otel.SetTextMapPropagator` come from `go.opentelemetry.io/otel`. The exporter constructor `stdouttrace.New` lives in `go.opentelemetry.io/otel/exporters/stdout/stdouttrace`. The type `propagation.TraceContext` is found in `go.opentelemetry.io/otel/propagation`. Finally, `sdktrace.NewTracerProvider` requires an aliased import, written as `sdktrace "go.opentelemetry.io/otel/sdk/trace"`.